**Q: I've only used the autocomplete kind of AI in my editor. My understanding is that the "agentic" tools can take on a task with several steps and plan it out. Do I have that right?**

Yes. Anthropic's article "How to scale agentic coding across your engineering organization" draws this same line. It says agentic coding tools differ from basic code completion in two ways: they understand broader context, and they handle multi-step tasks. They can also plan approaches and work through implementation details with less hand-holding than earlier AI coding assistants required. The phrase is "less hand-holding," and the article still calls for human oversight in areas such as legacy migrations and complex incidents. Claude Code, Anthropic's agentic coding tool, is one example: it understands a codebase, edits files and runs commands.